# Worked example: listing the identifier in each spend-limit variant

An engineer using the Anthropic Terraform provider (public beta, so breaking changes are possible) wants to know which String can be read from each variant of `items.source` in the `anthropic_effective_spend_limits` data source. That data source returns `items`, a read-only list of rows that report members' effective spend limits. A variant is a named block nested under a row's `source` or `scope` attribute.

Working through the schema, the engineer writes down these paths:

```
items.source.user.user_id
items.source.workspace.workspace_id
items.source.organization_service.service
items.source.rbac_group.rbac_group_id
items.source.seat_tier.seat_tier
```

All five end in a read-only String, and each is the one attribute listed for its variant. The first, `user_id`, is the tagged ID of the member to whom the spend limit applies. The second, `workspace_id`, is the tagged ID of the workspace to which the limit applies. The remaining three come with a type and no description: `service` sits under `organization_service`, `rbac_group_id` sits under `rbac_group`, and `seat_tier` sits under the variant that is also called `seat_tier`.

The engineer then looks for a String under `organization` and under `usage_tier` and finds none, because the schema lists no nested attributes for those two variants. They contribute no path to the list.

Repeating the exercise for `items.scope` requires changing only one word in each path:

```
items.scope.user.user_id
items.scope.workspace.workspace_id
items.scope.organization_service.service
items.scope.rbac_group.rbac_group_id
items.scope.seat_tier.seat_tier
```

Under `scope`, the types and descriptions match those under `source`, and `items.scope.organization` and `items.scope.usage_tier` again list no attributes.